# Briefing: The Structure of Zoom Phone Outbound Calling Endpoints

**Summary.** The Outbound Calling tag of the Zoom Phone API holds 24 operations, which are six operations repeated at four levels. This briefing follows the endpoint inventory in the Zoom plugin of Anthropic's knowledge-work-plugins repository.

**The levels.** A level is the entity that the settings belong to, and the path prefix names it. The account uses `/phone/outbound_calling/...`, a site uses `/phone/sites/{siteId}/outbound_calling/...`, a user uses `/phone/users/{userId}/outbound_calling/...`, and a common area uses `/phone/common_areas/{commonAreaId}/outbound_calling/...`.

**The six operations.** Two operations handle countries and regions, and four handle exception rules. In the operation IDs below, `{Level}` stands for Account, Site, User or CommonArea.

| Method | Path ending | Operation ID |
|---|---|---|
| GET | `countries_regions` | `Get{Level}OutboundCallingCountriesAndRegions` |
| PATCH | `countries_regions` | `Update{Level}OutboundCallingCountriesOrRegions` |
| GET | `exception_rules` | `list{Level}OutboundCallingExceptionRule` |
| POST | `exception_rules` | `Add{Level}OutboundCallingExceptionRule` |
| PATCH | `exception_rules/{exceptionRuleId}` | `Update{Level}OutboundCallingExceptionRule` |
| DELETE | `exception_rules/{exceptionRuleId}` | `delete{Level}OutboundCallingExceptionRule` |

On `countries_regions`, GET reads the level's outbound calling countries and regions, and PATCH changes them. On `exception_rules`, GET lists the rules and POST adds one, while updating or deleting a rule requires its ID in the path.

**Points to watch.** The inventory lists no GET for one exception rule by ID, so the list call is the only read it shows for these rules. Capitalization also varies: IDs beginning with `list` and `delete` are lowercase at the start, whereas those beginning with `Get`, `Add` and `Update` are capitalized.